Two different rejections greeted a food bank's developer on the day they tightened outbound access for a volunteer-rota agent. Both had status 400, and one listed hostnames.

Claude Managed Agents returns a 400 for two mistakes under `limited` networking, the deny-by-default policy. The first occurs at session creation, when the agent declares MCP servers that the environment does not allow; the error names the blocked hosts. It is fixed by setting `allow_mcp_servers: true` or by adding each MCP server domain to `allowed_hosts`.

The second occurs when `packages` is used while `allow_package_managers` is not `true`. Only that flag resolves it, since putting the registry in `allowed_hosts` is not enough. Both flags default to `false`. This block clears both errors:

```json
{
  "networking": {
    "type": "limited",
    "allow_package_managers": true,
    "allow_mcp_servers": true
  }
}
```